Separating the body of a `.local.md` file from its YAML frontmatter takes one awk command: `awk '/^---$/{i++; next} i>=2' "$RALPH_STATE_FILE"`. Each `---` line increments the counter `i` and is skipped, and lines are printed once `i` is 2 or more, which yields everything after the second marker. In the ralph-loop plugin for Claude Code, `hooks/stop-hook.sh` runs this against its state file and stores the result in `PROMPT_TEXT` as the prompt for the next iteration.